# Glossary: Claude thinking terms in the Anthropic Go SDK

**Thinking.** Claude's internal reasoning ahead of its answer, configured by the `Thinking` field of `MessageNewParams`.

**Adaptive thinking.** The mode recommended for Claude 4.6+ models. Nothing is fixed in advance: the model judges dynamically when reasoning is needed and how much. Developers combine it with the `effort` parameter to balance cost and quality.

**Effort.** In Go, the `Effort` setting under `OutputConfig`. It is the control for thinking depth on Claude Opus 5.6, Claude Sonnet 5.6 and Claude Opus 5.5, where thinking is always on. Those three start at `medium` when no value is given, while Claude Opus 5 starts at `high`.

**Thinking budget.** A fixed number of tokens for reasoning, the approach for models older than Opus 4.6 and Sonnet 4.6. It is requested with `anthropic.ThinkingConfigParamOfEnabled(N)`. Two limits apply: `N` cannot be under 1024, and it must be strictly smaller than `MaxTokens`. A budget of 1024 with `MaxTokens` of 1024 therefore breaks the second rule.

**Removed (of budgets).** The status of `ThinkingConfigParamOfEnabled(budgetTokens)` on Fable 5/5.1/5.2, Mythos 5/5.1/5.2, Opus 4.7+ and Sonnet 5+. A request that carries it gets a 400, and adaptive thinking takes its place. Claude Opus 5.5, Claude Opus 5.6 and Claude Sonnet 5.6 belong to this group.

**`anthropic.ThinkingBlock`.** A content item that carries reasoning in its `Thinking` field. One or more of them come first in the response's `Content`.

**`anthropic.TextBlock`.** The content item that follows the thinking blocks and carries the answer in `Text`.

**`block.AsAny()`.** The method whose result a Go type switch inspects to distinguish a `ThinkingBlock` from a `TextBlock`.